**Q: Can I make Claude Code refuse to write files outside the folders I'm working in, whatever permission mode I'm in?**

Yes. Claude Code 2.1.314 added a setting for this, `permissions.blockWritesOutsideWorkingDirectories`. It makes three tools refuse any path that lies outside the working directories: Write, Edit and NotebookEdit. The refusal holds in every permission mode, so switching modes does not lift it. Note the scope: the 2.1.314 changelog entry names those three tools and lists no others. If Write is pointed at a file outside the working directories, the call is refused, and the same goes for an Edit or a NotebookEdit aimed at such a path.